The `/pre-meeting` skill in Anthropic's Claude for Financial Advisors plugin builds a prep doc for a client review, and it may report both an alternative investment (alts) platform's total and the totals from the custodian that holds the household's accounts. The skill tells Claude that a gap between those figures is not a conflict, since the two systems hold different assets. It adds that the alts total must never be left out because of such a gap.